`DeepgramClient` is the class from the Deepgram Python SDK that the Claude Cookbook's Deepgram notebook (published April 10, 2024) uses to create its transcription client. The notebook imports it from the `deepgram` module together with `FileSource` and `PrerecordedOptions`, then constructs it by passing `DG_KEY`, the variable holding the personal Deepgram API key.

```python
from deepgram import DeepgramClient, FileSource, PrerecordedOptions

deepgram = DeepgramClient(DG_KEY)
```

The resulting `deepgram` object makes the transcription call whose text is later sent to Claude for interview questions.